# Decision Guide: ITSM, Project Tracker and Knowledge Base Tools for the Operations Plugin

This guide covers three kinds of tool that Anthropic's Operations plugin (in the `knowledge-work-plugins` repository) can connect to through MCP servers, the connectors between the plugin and outside products. In the plugin's files, a `~~category` placeholder takes the place of a product name and means whichever tool the user has connected for that category. `~~ITSM`, for instance, could refer to ServiceNow, to Zendesk, or to another service management tool that has an MCP server. The question for each category is whether your tool is an included server or one of the other listed options.

**Which service management tool do you run?**
- If it is ServiceNow, the plugin includes that server for `~~ITSM`.
- If it is Zendesk, Freshservice or Jira Service Management, it is listed among the other options.

**Where do you track projects?**
- Teams on Asana or Jira have an included server for `~~project tracker`; the Jira one is listed as Atlassian (Jira).
- Teams on Linear, monday.com or ClickUp are using one of the other options.

**What holds your knowledge base?**
- Notion and Atlassian (Confluence) are the included servers for `~~knowledge base`.
- Guru and Coda are the alternatives named for this category.

Atlassian users should note where each name falls. Jira is included under the project tracker category and Confluence under the knowledge base category, while Jira Service Management belongs to ITSM, where it is an alternative to the included ServiceNow server.